`SKILL.md` holds the main instructions of an Agent Skill, and its body has a recommended size: under 500 lines, for optimal performance. The advice is to act before that number is reached. Once the body approaches the limit, the author splits content into separate files, which Claude then loads only when needed. In Anthropic's PDF example, such files include `reference.md` for the API reference and `examples.md` for usage examples.